**`JwtBearerEvents.OnChallenge` in a C# MCP server**

`OnChallenge` is the ASP.NET Core handler where a C# Model Context Protocol (MCP) server can write its own `401` response. This is useful because the MCP C# SDK's built-in `401` challenge omits `scope`, and its `resource_metadata` URL can be wrong behind a proxy. The handler calls `context.HandleResponse()`, sets `WWW-Authenticate`, and adds `error="invalid_token"` if authentication failed. `resourceMetadataUrl` is the URL of the server's Protected Resource Metadata (PRM) document.

```csharp
options.Events = new JwtBearerEvents
{
    OnChallenge = context =>
    {
        context.HandleResponse();
        var error = context.AuthenticateFailure is null ? "" : "error=\"invalid_token\", ";
        context.Response.StatusCode = StatusCodes.Status401Unauthorized;
        context.Response.Headers.WWWAuthenticate =
            $"Bearer {error}scope=\"mcp:tools\", resource_metadata=\"{resourceMetadataUrl}\"";
        return Task.CompletedTask;
    },
};
```